Detecting and preventing fraud, automating customer service, optimizing portfolios and advising clients, and modernizing code are four areas where financial firms can put autonomous AI agents to work once the right agentic foundations exist. Anthropic calls these use cases high-impact and lists them in the fourth chapter of its financial services guide to building autonomous AI agents.